Deploying a new tool to an internal MCP server at noon changes nothing for a self-hosted sandbox worker that started at nine. In Claude Managed Agents (beta), a worker that wraps an MCP server as custom tools reads the server's tool list once, when it starts, and has no way to insert tools into a session that is running. Wrapped tools are declared, not discovered at runtime, so `EnvironmentWorker` (Python, TypeScript, and Go SDKs) serves the addition only after a fresh declaration and a restart.